The `effort` setting is one example of a tiny edit that can be a whole fix in eval hill-climbing, the loop of changing a Claude-powered app and rerunning a fixed eval. Supplying a single missing fact or adding a new tool can be complete in the same way. A change is judged by its effect on the score, and the length of the diff plays no part in that judgment.